**Q: I assumed the Brand24 app for Claude was meant only for data analysts. I do PR, so is it the wrong tool for me?**

No, PR specialists are named directly as part of its audience. The marketplace listing for the Brand24 app for Claude addresses four groups: marketers, PR specialists, agencies and analysts. Analysts are therefore just one of the intended types of user. For all four groups, the listing makes the same claim, which is that the app helps turn online conversations into actionable insights in seconds. You use it by asking Claude questions, and the answers draw on your Brand24 data.